**Q: How does `hipaa-default` check a mod's deletes, moves, copies and diffs?**

A: Claude Code's `hipaa-default` mod translates them into calls its deny rules cover. `$.fs.remove`, `$.fs.rename` and `$.fs.copy` count as `$.fs.write` of each path changed and `$.fs.read` of the path read. Where a `Bash` or `PowerShell` rule is set, they then count as `$.process.run` of `rm` and `rmdir`, `mv` or `cp`. A `$.fs.write` of non-UTF-8 bytes also meets those rules as a line of `tee` with its path. Core's Git answer to `$.vcs.diff` counts as `$.process.run` of `git diff`, `$.fs.list` of each folder down to a file it would name, and `$.fs.read` of a file it would patch. A web page opened for a mod counts as `$.process.run` of the opener, with the page's URL.